Claude for Excel, the add-in that brings Claude into Microsoft Excel, supports two ways of extending its work. Connectors pull external context into a workbook, and S&P Global, LSEG, and Daloopa are examples of them. Skills are reusable task recipes, and the add-in applies the ones that are enabled automatically while the user works. The add-in is generally available on Pro, Max, Team, and Enterprise plans.